**One letter to the requester, sent by the deadline, covers it, right? Is that what the dsar-response skill drafts?**

No, it drafts two. Step 5 of the dsar-response skill, in the privacy-legal plugin of Anthropic's claude-for-legal repository, produces an acknowledgment letter and a separate substantive response letter for a Data Subject Access Request. The skill's reason is that most regimes expect, or require, a prompt acknowledgment apart from the substantive response. It specifically says not to collapse the two into a single letter that waits until the 45-day deadline to go out. The acknowledgment targets same-day to 3–5 days after receipt, while the substantive letter follows by the statutory deadline or a tighter internal SLA.